Filing taxes, reconciling capital gains, auditing cost basis by checking cost of goods sold (COGS) per method, reviewing account columns as an ERP pre-check and analyzing at lot level are uses the TRES Finance report catalog gives to a report with more columns than the Transaction Ledger. The extra ones are Cost Basis ($), Realized Gain ($), COGS ($), Running Balance (T), Running Balance ($), Inventory Method and the ERP Account columns. Together with all the ledger's columns, they make up the TRES Finance report called Realized Gains & Losses.